Is the request for audit records or for adoption numbers? The answer decides which Anthropic API applies. Figures on how widely people in a Claude Enterprise organization use chat, projects, or Claude Code count as engagement and adoption data, and they come from the Claude Enterprise Analytics API with an Analytics API key. Audit or compliance data is a different category with key types of its own, and an organization that needs it should set up the Compliance API.